**I wanted to diff our Cowork OpenTelemetry resource attributes before and after an edit, but both sides just read `<redacted>`. Should I take it that nothing changed?**

No, that pair doesn't show it. In the Claude Compliance API activity `org_cowork_otlp_settings_updated`, `<redacted>` in `previous_otlp_resource_attributes` or `new_otlp_resource_attributes` means the attributes were set and their value is not recorded. Both fields can read `<redacted>` even though the attributes changed, so comparing the two strings reveals nothing about the contents.

Other values carry their own meaning. An empty string means the attributes were cleared. `previous_otlp_resource_attributes` can also be `<unavailable>`, meaning that whether attributes were set is not recorded. Null means unset or not modified by this update.